**"Add identity provider" in Claude centralized management**

"Add identity provider", on the **Identity providers** tab, is where an admin of a Claude parent organization begins connecting another SSO application. The admin gives it a distinct name that users will recognize, such as "Microsoft Entra" or "SubsidiaryCo Okta". When users at a domain can choose between two or more identity providers, the sign-in page can show that name to anyone who knows the domain, even someone without an account. The pencil icon next to the name on the identity provider's page renames it. Multiple identity providers is in beta for centralized management on Enterprise plans and Claude Platform.